Assignment to Priority Tier gives a Claude API request precedence over other requests, but no exemption from rate limits. Such a request pulls from two pools at once: the organization's Priority Tier capacity (committed input and output tokens per minute) and its regular rate limits. If servicing the request would exceed the regular rate limits, the API declines it. Priority Tier is a legacy service tier, usable only by organizations with an existing commitment.